**Q: We don't have Figma hooked up to anything, so the Design plugin in knowledge-work-plugins is useless to us until we do. Correct?**

That isn't correct. Every command and skill in Anthropic's Design plugin works standalone, without any integrations. You supply the input yourself: describe a design, paste screenshots, or, for research synthesis, paste transcripts.

The plugin's README says the commands get "supercharged" when you add MCP connectors, the integrations that link the plugin to tools such as Figma. With the Figma MCP connected, for instance, a design critique can pull designs directly and a handoff spec gets exact measurements and tokens. Other connectors help elsewhere: a knowledge base brings brand voice guidelines to UX copy, and user feedback tools let research synthesis pull raw data.